**Q: Stream or webhook? I'm designing the backend around Claude Managed Agents and can't tell which one I'm supposed to use to follow a session.**

Claude Managed Agents (beta) supports both, for different jobs. Streaming delivers the session's events to your client as they happen, and it is where you handle `tool_use`, the agent's tool calls. Webhooks notify you of session state changes without polling.

A webhook setup has three parts. The endpoint is registered in the Console. Each delivery is verified with HMAC. The payload is thin, so your handler follows it with a fetch to get the details instead of expecting them in the notification. A chat interface that answers tool calls suits the stream, while a backend that only reacts to state changes suits webhooks.